**Two betas compared: `inline-tools-2026-09-15` and `compact-2026-09-04`**

Both betas give Claude API harnesses a way to make a change that would otherwise fail the preserved-thinking prefix check, the test that models such as Claude Fable 5.1 apply to confirm that the conversation before a replayed `thinking` block is unchanged. They solve different problems.

| | `inline-tools-2026-09-15` | `compact-2026-09-04` |
|---|---|---|
| Need | New definition under an existing tool name | Shorter history that keeps thinking |
| With the beta | Append a `tool_addition` carrying the new definition | On-demand compaction |
| Without it | Offer the changed text under a new name | Retained turns' thinking cannot verify after client-side trimming |

**Tools.** Lacking the first beta, a harness has no append-only way to change a same-name tool. A renamed tool is a late addition: append it with `defer_loading: true` (safe while unreferenced), and announce it with `tool_addition` in an appended system message. Never append a regular tool. This needs a model that accepts mid-conversation system messages, which Claude Sonnet 5 does not.

**History.** The second beta matters for three patterns:

- `rolling_truncation` (`blocks_removed`): a window like `messages[-N:]` drops the oldest turns whole. On-demand compaction keeps the thinking only if the window summarizes.
- `tail_kept` (`blocks_removed`): older turns are removed or summarized while the first message and newest turns stay verbatim. Their thinking verifies behind an on-demand compaction block.
- `compaction_summary` (`blocks_replaced`): a shorter summary replaces older turns in place, with the tail intact.

A harness that keeps a verbatim tail without this beta should send `drop_block` (a `prefix_mismatch_behavior` mode) from the compaction onward, or strip that thinking as a recorded decision. The strip must never happen mid tool-round. Simple compaction, replaying nothing older than the summary, is a further option.